# Questions administrators ask about the preinstall folder for Claude Desktop SSH sessions

With `sshHostProgramsPreinstalled` set to `true`, Claude Desktop 6.6395.0 or later (6.6395.1 or later on a Mac) runs the remote server and Claude Code for SSH remote sessions from `/usr/libexec/claude-desktop-ssh` on Linux hosts.

**Can many hosts mount one copy from a network share?**
No. The folder belongs on each machine's own disk or in the container's image.

**Our SSH logins start in a container. Where do the files go?**
Install them in the image of the container where the logins start.

**Sessions start normally. Does that prove the installation is correct?**
It doesn't. An unmet condition can show users the card "Ask your admin to check Claude's installation", but Claude Desktop doesn't find every fault, so the administrator checks the folder's conditions directly.

**The `srv` folder inside the preinstall folder has the wrong mode. What is the repair?**
For `/usr/libexec/claude-desktop-ssh` or any folder inside it, write down the versions that it holds, delete it as root, and reinstall each version.

**What if another account can write to `/usr/libexec` or `/usr`?**
Those folders are above the preinstall folder. If one of them isn't owned by root, or another account can write to it, treat the host as compromised.

**Is the job finished once the file or folder is replaced?**
Three steps remain. Repeat the check of owners, modes and checksums, then list what still runs from the folder. As root, end each program whose line ends in `(deleted)`; `kill` is one way to do it. The work running under such a program ends along with it. Programs without that ending stay running.